**Our own OAuth client: fill in Registration endpoint anyway?**

*We registered an OAuth client by hand for our MCP tunnel connector in Claude Enterprise. I was going to complete every box in Tunnel OAuth configuration to be thorough. Any harm?*

Leave that box empty. **Registration endpoint (optional)** must be blank when you use your own OAuth client. It's required in the other case, dynamic client registration.

You still fill in **Token endpoint**, which is the endpoint's `https://` URL on the tunnel hostname of the authorization server's route. A registration URL, when you need one, has the same form. For a route named `auth`:

```
Token endpoint:        https://auth.abc123.tunnel.anthropic.com/oauth/token
Registration endpoint: https://auth.abc123.tunnel.anthropic.com/oauth/register
```

With your hand-registered client, only the first line applies.